Three repositories landed on one engineer when a supply-chain planning startup merged its teams, and each agent's config names a different Claude Fable model. She wants to know whether any is a typo and whether the agents can share one token budget.

All three are Active on the Claude API:

- Claude Fable 5.2: `claude-fable-5-2`
- Claude Fable 5.1: `claude-fable-5-1`
- Claude Fable 5: `claude-fable-5`

These strings are aliases, the names used as model IDs in requests, and none of the three has a separate dated ID. Each has a 1M-token context window and a 128K-token max output, so one budget works across the agents.

Equal limits do not make them drop-in replacements. Claude Fable 5.2, the current Fable and the successor to Claude Fable 5.1, comes with breaking changes; for example, no model released earlier reads its thinking blocks, Claude Fable 5.1 included.